**Q: In my own MCP client, when should I close the connection to the server, and how do I make sure that happens if something crashes?**

Keep the connection open for as long as you need the server, and always close it afterward. A `finally` block is a good place for that. In the Python client from the Model Context Protocol (MCP) tutorial, the `cleanup` method closes the connection and shuts down the server subprocess, and `main` calls it in `finally`, so it also runs after an error. In shortened form:

```python
client = MCPClient()
try:
    await client.connect_to_server(sys.argv[1:])
    await client.chat_loop()
finally:
    await client.cleanup()
```

Your client should handle server disconnections as well.